**Q: Anthropic's feature eligibility table marks a feature as eligible for Legacy ZDR. Does that mean I can use it on Microsoft Foundry and it's covered?**

The table answers only part of that. When legacy zero data retention (Legacy ZDR) is enabled for your Azure subscription, it covers the features that the feature eligibility table marks as eligible. Two more checks remain:

1. **Availability.** Being eligible doesn't tell you that Foundry offers the feature. Look it up in the feature support list for Claude in Microsoft Foundry.
2. **Exclusions.** Anthropic lists what Legacy ZDR does not cover, and those exclusions apply to Foundry calls as well.

Go through the eligibility table, the Foundry feature support list and the exclusions for each feature that you plan to use.